# Questions and Answers: Using the Zoom Plugin's macOS Versioning Notes

The Zoom plugin for Claude is a partner-built plugin in Anthropic's `knowledge-work-plugins` repository on GitHub. Its Meeting SDK skill files include a reference on versioning and compatibility for Zoom's macOS Meeting SDK (software development kit).

**Which SDK version were the notes written against?**
The local package observed for the reference was `v6.7.6.75900`.

**Which documentation did they draw on?**
The stated baseline was the macOS Meeting SDK docs tree as it stood when it was crawled. "Current" in that statement refers to the time of the crawl.

**The SDK docs show advanced features in two places. Are there two APIs?**
No, according to the Zoom plugin's reference. It notes that the docs contain both top-level paths and nested paths for advanced features, and it says to read them as parallel ways of organizing the documentation. A developer who finds an advanced feature under both kinds of path should not assume that two separate APIs exist. The reference files this point under "Contradiction/Drift Notes".

**When moving to another SDK package, what should be tested first?**
Custom user interface (UI) features come first. The reference lists annotation, share and immersive as the features to verify at the start of upgrade testing.

**How do these answers fit together?**
The recorded package version and docs baseline tell a reader what the notes reflect. The remark on duplicated paths helps in reading Zoom's documentation for advanced features, and the testing advice says where to look first once an app is running on a new package.